**A flaky test as a first task**

A tedious bug that is not actually difficult, such as a flaky test that keeps getting postponed, needs more than line suggestions. Autocomplete in Copilot or Cursor proposes only the next few lines, while this job involves opening files, running commands and editing in several places until the problem is solved. Handing over a whole problem in this way is what Claude Code, an agent, is for, and such a bug is a recommended starting point. The developer names the problem and skips the walkthrough, because Claude Code reads the code itself.